**Is there a special header for managing Claude Tag Bundles over the API? A teammate told me it's generally available now.**

Your teammate is mistaken on the status: the Claude Tag API is in beta. Its beta header is `experimental-claude-tag-2026-10-21`. This is the API that reads and changes Claude Tag Bundles, the objects that hold a name, a description, and instructions and that you attach to Slack channels or Slack workspaces.

Check eligibility before you build anything, because the Claude Tag API is available only to Claude Enterprise organizations. If your organization isn't a Claude Enterprise organization, the API isn't open to it.